**Contracted start date in a sales-assisted Claude Enterprise migration**

The contracted start date is the day an organization is provisioned when it migrates from a Claude Team plan to a sales-assisted Enterprise plan, one arranged through the Anthropic sales team. Provisioning on that date follows once the agreement is countersigned, so the go-live time should be agreed with the account executive before countersigning. Activation may not complete until later in the day. The internal rollout is best planned for the next business morning, which avoids disruption mid-workday.